After months of gluing help articles into one long prompt string, the developer of a photo editing app's support bot still can't show which article backs an answer. She writes a change proposal, and the team's template has a line for the data retention status of any feature being adopted.

The feature she is proposing is search results in the Claude Messages API: each article becomes a `search_result` block with its own `source` and `title`, and setting `citations.enabled` to `true` turns on citations that carry those values.

For the template line, search results are eligible for zero data retention, with one exception to record: restrictions apply to the models designated Covered Models. The feature itself is available on every model, but that availability doesn't remove the restriction, so she needs to check whether the bot's model is a Covered Model. The eligibility applies to `/v1/messages` with a `search_results` source.